**Who could search the web with Claude on March 20, 2025**

Two conditions decided access on March 20, 2025: being a paid Claude user and being in the United States. Everyone who met both could try the new capability in feature preview. Free-plan users and people in additional countries were not yet included, though Anthropic described their support as "coming soon." These were the launch terms of web search, Claude's feature for looking up information on the internet.